**Keeping one slow tool from holding up other Managed Agents calls**

Suppose a person is still reading an approval prompt when the agent issues a second tool call that is already allowed. A Python client for Claude Managed Agents can serve both at once by giving each prompt and each tool run a task of its own. The reference custom tool loop (Python 3.11+, `anthropic` 2.19.0+) does so with asyncio: the developer's `approved_by_user` and `call_tool` functions are `async`, the tasks live in an `asyncio.TaskGroup`, and requests go through the async client's beta sessions namespace.

```python
from anthropic import APIError, AsyncAnthropic

sessions = AsyncAnthropic(max_retries=10).beta.sessions
```